**Grant signing is metered by organization and by minute**

The signing limit for workload authorization grants (beta) caps how many grants Anthropic signs for one organization each minute. A grant is the short-lived JWT that gets exchanged for an access token when a Claude Managed Agents session calls an MCP server. Once the organization goes over the limit, calls that need a new access token fail until the next minute.